Claude Code and Cowork sit partly outside Inference hooks file checks (beta, Claude Enterprise), the feature that lets an AI security server allow or deny claude.ai uploads. As products, they aren't checked, or aren't always checked. Project documents that either one writes from a member's computer, while signed in with that member's account, are covered. Project documents that a member saves are covered as well.